A nonprofit's operations manager has a call with an outside lawyer tomorrow about dismissing a longtime program coordinator, and he is unsure what to bring. When a user configured as Non-lawyer says no attorney has reviewed a termination, the termination-review skill in Anthropic's employment-legal plugin has Claude supply a brief for that conversation. It covers:

- The employee, jurisdiction, reason and planned date.
- Every high-risk flag the review surfaced, with detail.
- Jurisdiction-specific findings on final pay, PTO, required notices and mass-layoff rules, and where they were cited from.
- Severance and release analysis, including older-worker-protection angles under OWBPA, the federal law that imposes release requirements when the employee is 40 or over.
- Open questions and what is unresolved.
- What could go wrong, meaning the claim theory the fact pattern supports.
- What to ask the attorney.

The manager takes that brief into the call.